# Runbook: ending an agent's token access to an MCP server

On a self-hosted Claude Managed Agents server, an agent identity token is a short-lived JSON Web Token (JWT) that the server signs to name one agent. The server sends it with that agent's MCP calls. Use this runbook when an agent should stop presenting tokens to an MCP server.

**1. Stop new tokens.** Either remove the MCP server entry from the agent, or archive the agent.

**2. Allow for tokens already sent.** Neither action cancels a token that has left the server. Such a token works until the time in its `exp` claim, which is at most 5 minutes by default. During that window, anyone who holds the token can act as the agent at the token's audience, meaning the receiver that the token was signed for.

**3. Consider who might hold a copy.** The server keeps the token from the model and from the worker that runs the agent's shell and file tools. When an MCP server repeats the token plainly, for example in a tool's error message, the server substitutes `[agent token removed]`. An MCP server that splits the token into pieces or encodes it differently in a tool result gets past that replacement. The model then reads it, and so can anyone with read access to the session's events, including the worker. Vault secrets get no such replacement in tool results, even for a simple echo.

**4. Review the destinations.** In the settings file, each audience under `agent_identity` has a `urls` list of URL prefixes, and that list limits where the server sends a token:

```yaml
direct:
  audiences:
    - audience: https://mcp-gateway.example.com
      urls:
        - https://mcp-gateway.example.com
```

Tokens should go only to MCP servers whose operator you trust, so check each prefix against that standard.